Tier 0 in the severity ranking of preserved-thinking breaks on the Claude API means "fine, not an edit". On models with preserved thinking, such as Claude Fable 5.1, the API compares the prefix before each `thinking` block (system prompt, tool set, earlier messages) with the one that produced it. Tier 0 actions leave that prefix unchanged and need no fix: `cache_control` markers, reordering the `tools` array, server-side threshold compaction and context editing, a retry, a regenerate, rewind, restored checkpoint or branch, and editing and resubmitting the latest turn.